**Q: I'm debugging a multi-tool conversation on the Claude API and I'm about to print the message list. What should be in there?**

Expect four kinds of entries in the conversation history:

- The user message with the request.
- An assistant message containing both text blocks and tool use blocks, where a tool use block is Claude's request to run a tool.
- Tool result messages, which carry what the tools returned.
- Follow-up assistant messages.

The Python reminder example in the Claude Academy course "Building with the Claude API" has this structure. Its history starts with a request for a reminder 177 days after January 1, 2050, shows assistant messages that pair a TextBlock with a ToolUseBlock, and includes a tool result reading "Monday, June 27, 2050 12:00:00 AM".